**I used the PowerPoint Skill on claude.ai and assumed it's a web-app-only thing. Is my backend out of luck?**

Your backend can use it too. Anthropic's pre-built Agent Skills are available on the Claude API as well as on claude.ai and some cloud platforms. They cover common document tasks for four file types: PowerPoint, Excel, Word, and PDF.

With the Messages API, you list the Skill's `type` and `skill_id` in `container.skills` and include the code execution tool, because Skills run in that tool's container. Claude then uses the Skill automatically when it is relevant to the request. For cloud deployments, check your specific platform, since pre-built Skills are offered on some cloud platforms only.